**429 from the Claude Messages API. How do I know which limit I tripped?**

Read the error, because it describes the rate limit that you exceeded. Each model class is measured three ways: requests per minute (RPM), input tokens per minute (ITPM) and output tokens per minute (OTPM). Passing any one of them is enough to get a 429.

There's also a cause outside those three. A sharp increase in usage can produce 429 errors through ramp limits, which cap how quickly your token usage on a model may grow.

For the retry, look for a `retry-after` header on the response. When it's present, its value is the number of seconds to wait before you send the request again.